A new hire launches a Claude Managed Agents session on the team's self-hosted setup, and it hangs at its first tool call with no sandbox in sight. The openshell-policy reference in anthropics/claude-quickstarts runs two proofs around sandbox creation, both against base plus ceiling, where the ceiling is the most network access that kind of agent may ever hold.

Before creation, `prepare` proves that base plus the starting grants fits inside that boundary. If the proof fails, no sandbox is made and the session waits on its first tool call, which matches what the new hire sees.

Just after creation, `verify-sandbox` proves the policy the gateway reports for the sandbox, since a gateway-wide policy or a provider could have added to it. If this proof fails, no worker runs and the sandbox is stopped, because another sandbox would come out the same.